Does EBITDA bridge, does sources & uses (S&U) balance, and is the returns math consistent? Claude is told to check those three points so that the financial tables of a private equity investment committee memo tie. The instruction appears among the important notes of the ic-memo skill, part of the valuation-reviewer agent plugin in Anthropic's anthropics/financial-services repository.